**The "denied" outcome of `auto` in Claude Managed Agents**

"Denied" is what happens under the Claude Managed Agents `auto` permission policy, where the server evaluates each tool call, when a call is evaluated as high-risk. The tool does not run. The agent receives an error tool result with `is_error: true` and this text:

```
Permission to use {tool_name} has been denied.
```

The session keeps running after the denial, and your client cannot override it.